Take a job on Claude Platform that calls five functions in a row. Handled one call at a time, it produces five pairs of `tool_use` and `tool_result` blocks, the requests and outputs of each tool call, and those outputs accumulate in context. The alternative is for Claude to write one script covering all five calls and for Anthropic's code execution sandbox to run it, which keeps the in-between outputs out of the conversation history altogether. This alternative is called programmatic tool calling.